After the IAM work is done in an AWS account or Google Cloud project, whoever began linking it for user profiles has to return to Anthropic's Verification Portal. A question about purpose may be waiting there. It deserves care, since revising the answer could mean contacting Anthropic support; an account or project serving end customers gets **Customer use**. The sign that everything is finished is the account or project appearing in the portal as **Linked**.